Portfolio Review, the fourth numbered part of the prep doc written by the `/pre-meeting` skill in Anthropic's Claude for Financial Advisors plugin, is meant to stay a meeting summary. Instead of deepening it inline, the skill has Claude close it with a single line offering to run `/portfolio-rebalance-review` for the full picture: a full drift analysis, rebalancing options, tax-aware trades and a rationale memo.